# Decision guide: tool runner or manual loop for the browser toolset

Anthropic's Python and TypeScript SDKs include a browser toolset class, in beta, which connects Claude's browser use tool to a driver that operates the browser. The agentic loop can come from the SDK's tool runner or from your own code.

**What stays the same.** Either way you need a driver. Each one must have the state report method, `_browser_state` in Python or `browserState` in TypeScript. A small custom driver might add `navigate`, `screenshot` and `left_click`, delegating to your own wrapper around a library such as Playwright. Calls skipped after a failure also receive the same answer under both approaches.

**What moves to your code in a manual loop.**

| Job | What you write |
| --- | --- |
| Requests | `client.beta.messages.create`, with the toolset in `tools` |
| History | Append `response.content` as an assistant message |
| Termination | Break when the response has no toolset calls, and cap the turns, for example with `MAX_TURNS = 10` |
| Execution | Answer each member call in order with `tool_result` (TypeScript: `toolResult`) |
| Failures | Stop running calls after the turn's first failure |
| Replies | Append all of the turn's results as one user message |

A member call is a request from Claude for one browser action, such as a click.

**The detail to get exact.** Every call skipped after a failure is answered with "Not executed: an earlier action in this turn failed." word for word, with `is_error` true and that call's `toolset_name`. The tool runner sends this answer for you.

**Choosing.** Pick the tool runner if you want the SDK to handle the loop, or if you want early start, its option for beginning calls while the response is still streaming. Write the loop yourself if you want to issue each request and assemble each message directly.